**Q: What did DoorDash's CTO mean by a "cat and mouse game"?**

Andy Fang, DoorDash's co-founder and CTO, used the phrase in Anthropic's Office Hours interview with Boris Cherny while discussing problems that come with shipping more code. He said a lot more security-related issues were cropping up industry-wide, not just at DoorDash, and that teams now need to figure out how to get AI to help catch those issues before code ships to production. The "cat and mouse game" was his description of keeping pace: as capabilities and throughput increase, people have to catch up and use AI to help streamline the automation.